**Bota plugin for Claude: which tools does it expose?**

The Bota plugin provides five tools. The plugin connects Claude to the recordings and transcripts from your Bota device, and its Claude marketplace listing names these:

- `fetch`
- `list_recordings`
- `search`
- `get_recording_media`
- `get_recording_audio`

Bota is read-only, so Claude can search, read and play your recordings through the plugin but can't change, share or delete them. You ask Claude a question about your recordings, such as what was decided in a meeting, and the results come back in an interactive Bota card.